**Q: Found a string starting `sk-ant-oat01-` in our token exchange output. Is that a long-lived API key I should store?**

No, it is a short-lived Anthropic access token. A Workload Identity Federation exchange at `POST /v1/oauth/token` returns it in `access_token`, as part of a standard OAuth 2.0 token response (RFC 6749 §5.1). Send it to the Claude API as a bearer credential:

```http
Authorization: Bearer sk-ant-oat01-...
```

Two neighboring fields tell you how to handle it. `token_type` is always the string `Bearer`. `expires_in` is an integer that counts the seconds until the token expires, so read the lifetime from there. The response also includes `scope`, the OAuth scope granted by the matched federation rule.